An on-call engineer alerted about a Claude Managed Agents vault credential that could not be refreshed needs to know which credential it was. The webhook supplies that as an ID inside the event's `data` object. In Python, after verifying with the beta method `client.beta.webhooks.unwrap()`, forward the ID to your own alerting code:

```python
data = event.data
if data.type == "vault_credential.refresh_failed":
    alert_oncall(data.vault_credential_id)
```

The event type to subscribe to is `vault_credential.refresh_failed`, and the ID field is `data.vault_credential_id`.